**Q: So I started an incognito chat thinking it'd be a throwaway question, and now it's turned into a really useful trip plan. How do I switch it to a normal Claude chat so it's kept?**

You can't switch it. Once started, an incognito chat in Claude cannot be converted to a regular chat or saved to your chat history, because it's a temporary conversation from the outset. Copy the trip plan somewhere else while the chat is still open. Don't click the "x" in the upper right corner until you have it, since a closed incognito chat cannot be reopened. To continue planning in a conversation that is kept, start a regular chat and paste the plan in.